The `start` skill in Anthropic's productivity plugin forbids Claude from launching the dashboard with `open` or `xdg-open`. The reason it gives is that in Cowork, Anthropic's agentic desktop application, the agent runs in a VM, so shell open commands won't reach the user's browser. Claude is told to give the user this message instead:

"Dashboard is ready at `dashboard.html`. Open it from your file browser to get started."